Andrew Joncas, Assistant Vice President of Enterprise Data and AI at Syracuse University, led a team that faced a data readiness problem. Building the university's Claude-based agentic platform was the straightforward part, Anthropic's case study says, but preparing the data was not, since few people fully understand the data relationships and rules accumulated over decades. The team recorded departmental meetings in which staff debated the rules governing their own data, then fed the transcripts into Claude so it could learn the governing logic.